An app with a panel for Claude's reasoning will have nothing to put in it if the request relies on defaults. On Sonnet 5 and later, Opus 4.7 and later, Mythos 5/5.1/5.2 and Fable 5/5.1/5.2, the Claude API omits thinking text unless asked, so the streamed thinking content is empty. Filling the panel takes an explicit opt-in through the `display` field, which the TypeScript request sets to `"summarized"`.

```typescript
thinking: { type: "adaptive", display: "summarized" }
```